Neither zero data retention nor HIPAA eligibility covers Messages API requests in which Claude is given the sandboxed code runner. On the retention side, data in the server-side container is kept for up to 30 days. The requests in question are calls to the `/v1/messages` endpoint that include the `code_execution` tool, known on Claude Platform as the code execution tool.